Two questions come up when a developer plans OpenTelemetry spans for Claude requests: which model, and which platform? The first needs no checking, since no model is left out. The second matters once Managed Agents is involved. Amazon Bedrock, Amazon Bedrock (bedrock-runtime), Claude Models on Google Cloud (Google managed), and Microsoft Foundry list the Messages API alone, while the Claude API, Claude Platform on AWS, and Claude Models on Google Cloud (Anthropic managed) list both APIs. This is the availability pattern of SDK tracing in the Anthropic SDK.